A frontend developer browsing riv2025-long-horizon-coding-agent-demo, Anthropic's archived re:Invent 2025 repository, wants to know where the app that the agent writes ends up and how it reaches a live preview without anyone pushing code.

Generated code lives on a Git branch called `agent-runtime`. The agent clones the base branch, `main`, checks out `agent-runtime` and commits its work there. A post-commit hook, installed when the container starts, auto-pushes each commit to that branch. The push triggers the GitHub Actions workflow `deploy-preview.yml`, which builds and deploys, and CloudFront, which fronts the hosted preview, updates.

One management command affects this branch:

```bash
make reset
```

Running it wipes `agent-runtime`, so the generated code on that branch is removed along with it.